Tool calls by the merchant agent in Anthropic's `commerce-agents` repository do not wait for the model to finish a round on the Messages API runtime. As soon as a call's content block is closed it starts running, and the model carries on writing. The portal receives each call's `status` line in the `label` of its `tool_call` event. A deployment that wants a streaming component's `ui_partial` frames on every visible change, instead of on structural changes, uses `eager_partial_frames`. The early execution itself goes by the name `eager_tool_dispatch` in the `merchant_agent_runtime` package.